Formatting a court caption teaches a law student little compared with working out the analysis and strategy of a case, yet first drafts absorb an enormous amount of clinic students' time. That is the reasoning Anthropic's claude-for-legal repository gives for generating the first draft from case notes and practice-area templates and leaving the student free for the thinking. The reasoning appears as the stated purpose of the draft skill in the repository's legal-clinic plugin.